**What counts as an acceptable verdict response?**

*I want our Inference hooks server to return 202 with a long debug payload alongside the verdict. Any 2xx is fine, right?*

No. With Inference hooks on Claude Enterprise, your AI security server must reply with HTTP 200 and a valid verdict body of at most 64 KiB, within the timeout you set. Each miss has its own error:

* `DlpWebhookStatusError`: any status other than 200, including your 202 or a redirect.
* `DlpWebhookResponseError`: a 200 whose body isn't a valid verdict or exceeds 64 KiB.
* `DlpWebhookTimeoutError`: no verdict before the timeout.

All three count toward the circuit breaker, which stops enforcement after sustained server failures. The exception is shadow mode, where denials block nothing and no error counts toward the breaker.